**Q: We're building a little Slack bot that tells people when their Claude spend increase gets approved. Will Anthropic also message them? I'd hate for folks to get pinged twice.**

By default, yes: Anthropic emails the requester when you approve through the Claude API's beta Approve Spend Limit Increase Request endpoint (`POST /v1/organizations/spend_limit_increase_requests/{spend_limit_increase_request_id}/approve`). To skip that email, set the optional boolean body parameter `suppress_notification`:

```json
{
  "amount": "50000",
  "period": "monthly",
  "suppress_notification": true
}
```

With that flag set, the approval still writes the per-user spend limit and moves the request to `approved`, and your bot can handle the announcement. Leave the parameter out whenever you want the requester to receive Anthropic's email.